**Customer-managed key and bucket key in an EFS setup**

A customer-managed key is attached to a workspace, while a customer-owned Google Cloud Storage bucket under Enterprise Frontier Safeguards (EFS, in beta) has a key of its own. These should be two different keys. Attaching the customer-managed key to the workspace is permanent, so check that it isn't the bucket's key before you attach it.